**I've been running everything on Opus because I figured the biggest model is always the safe bet. Now my Claude Max usage credits disappear fast. Should I switch?**

For most tasks, yes. On paid Claude plans (Pro, Max and Ultra), usage credits pay for what you use past your included limits, and they are billed at standard API rates. Opus models have higher token costs than the alternatives. Anthropic recommends its most efficient Haiku model or the most recent Sonnet model for most work, because both give excellent performance at a lower token cost than Opus. Choosing Haiku or Sonnet for the bulk of your requests helps you manage credit costs while staying productive.